During code review on a property-maintenance bot, a senior engineer flags a line beginning with `client.beta`. She asks whether the bot's cross-session notes depend on an experimental API feature that needs a special header.

They don't. The notes come from the Claude memory tool, which is stable and requires no beta header. What lives in the SDK's beta namespace are the convenience layers: the memory helpers and the tool runner, which drives the tool-use loop. In Python that is why the call reads `client.beta.messages.tool_runner`:

```python
import anthropic
from anthropic.tools import BetaLocalFilesystemMemoryTool

client = anthropic.Anthropic()
runner = client.beta.messages.tool_runner(
    model="claude-opus-5-6",
    max_tokens=1024,
    messages=[{"role": "user", "content": "Note that unit 4B has a leaking faucet."}],
    tools=[BetaLocalFilesystemMemoryTool(base_path="./memory")],
)
```

The same tool can also be requested through the regular `client.messages.create` call with `{"type": "memory_20250818", "name": "memory"}`, in which case the application runs the loop and the handler itself.